Declan, an engineer at a game studio, is building a Python MCP (Model Context Protocol) server for Jira. His draft label mentions sprint reports, the one feature finished so far, and ends with the year. A teammate asks whether a convention exists.

One does. The Python MCP Server Implementation Guide in Anthropic's mcp-builder skill says Python MCP servers must be named in the format `{service}_mcp`, lowercase with underscores. Its examples are `github_mcp`, `jira_mcp` and `stripe_mcp`. The name should be general rather than tied to specific features, descriptive of the service or API being integrated, easy to infer from the task description, and without version numbers or dates.

Declan's draft fails two of those points, the feature and the date. He passes the corrected name to the constructor of FastMCP, the MCP Python SDK's server framework:

```python
mcp = FastMCP("jira_mcp")
```